A mobile developer's plugin test keeps failing, and he suspects two things. The setup script he attached to the case may never have run, and he can't inspect the files Claude produced during the run.

Two flags of `claude plugin eval`, the Claude Code command (v2.1.269 or later) that runs a plugin against test cases, address this, and both are off by default. `--scaffold` runs each case's `scaffold_script`, so passing it makes sure his script executes. `--keep-temp` keeps every run's sandbox directory and prints its path, which lets him open the directory afterward and debug what Claude produced.

```bash
claude plugin eval . --scaffold --keep-temp
```

He can use either flag alone, for example `--keep-temp` for a suite whose cases have no setup script.